**Fields of the `AllowAnthropicCMEKDecryptExistingData` statement**

`AllowAnthropicCMEKDecryptExistingData` is the Sid of an `Allow` statement for an AWS KMS key that already protects data under customer-managed encryption keys (CMEK). Add it when replacing that key's policy, so Anthropic can still decrypt the data. It grants `kms:Decrypt` on `*` to Anthropic's role.

```json
{
  "Sid": "AllowAnthropicCMEKDecryptExistingData",
  "Effect": "Allow",
  "Principal": {
    "AWS": "arn:aws:iam::915198916910:role/anthropic-cmek-client-us"
  },
  "Action": "kms:Decrypt",
  "Resource": "*",
  "Condition": {
    "StringEquals": {
      "kms:EncryptionContext:anthropic:compartment_uuid": ["<COMPARTMENT_UUID>"]
    }
  }
}
```

The array under `StringEquals` needs the compartment ID of every workspace the key is or was attached to.